When a server holds data that would give a language model useful context, perhaps a source file, the schema of a database, or information particular to one application, the Model Context Protocol (MCP) offers a standard way to share it with clients. Under the 2026-07-28 specification, each piece of shared data carries a URI (RFC 3986) that distinguishes it from all the others. MCP calls these URI-identified pieces of data resources.